OpusClip, the AI video clipping company, used Claude Code to automate the review of its sales calls. Anthropic's case study reports that review coverage rose from 5–10% of calls, done manually, to 100%, done automatically. Every conversation now also gets a structured coaching brief generated as part of the automated review.